Yuki ported an agent from Python to TypeScript. She copied over the two environment settings that limit helper agents, and afterwards the agent's process had lost variables such as `PATH`.

The two Claude Agent SDK languages treat the `env` option differently. The Python SDK merges `env` into the inherited environment, so her original code needed only the new variables. The TypeScript SDK replaces the subprocess environment with `env`, so anything not listed is gone. The fix is to spread `process.env` into the option:

```typescript
env: {
  ...process.env,
  CLAUDE_CODE_MAX_SUBAGENT_SPAWN_DEPTH: "1",
  CLAUDE_CODE_MAX_CONCURRENT_SUBAGENTS: "5",
},
```

With the spread, `PATH` is kept and both variables are added. They cap subagent nesting depth and concurrency in TypeScript SDK v0.3.219 and Python SDK v0.2.127 and later; on earlier releases, some limits are missing or default differently.